**Q: Say a Claude Code session goes idle, my self-hosted runner lets it go, and the user types a message while my `post-session` hook is still pushing. Could another runner pick it up mid-push?**

Not on a runner at v2.1.236 or later. When the released session is idle after a turn, or timed out at startup, the runner stops the Claude Code child process, runs the `post-session` hook to completion, and only afterward releases the session. A message sent in that window can't resume the session on another runner until the hook finishes.

A session whose turn has ended and that holds only background tasks counts as idle. Sessions waiting on a prompt, such as a permission prompt, are released before the hook runs. Self-hosted environments are in public beta on Team and Enterprise plans.